Collecting ad files from clients and production partners can be done by sending them a one-time upload link. What they upload ends up in the advertiser's shared library and Meta ad account, ready to publish, and the advertiser also has the option of uploading assets directly. Both routes are described in the Claude marketplace listing for Extuitive's plugin for Facebook and Instagram advertisers, which is called Lena.